**Q: I'm building a retail assistant on Claude Managed Agents. Each shopper has their own tastes, but our promos and size charts are the same for everybody. How would you organize the memory?**

Use two kinds of memory store, the persistent file collections that a session attaches through its `resources` list. Give each customer their own store with `"access": "read_write"`, so the agent can record sizes, budget and material preferences as it learns them. Then keep one store of brand-wide knowledge, such as current promotions, sizing guidance and stock notes, and attach it to every session with `"access": "read_only"`.

This per-customer plus shared layout is a common pattern, and it fits easily within the limit of eight stores per session. Memory stores are part of the Claude Managed Agents public beta, so the API may still change.